**Q: I manage paid social for a couple of small shops and spend half my week pulling numbers. What kind of reporting and analysis can Adspirer Social Ads actually do in Claude?**

According to its Claude marketplace listing, the Adspirer Social Ads plugin reports on four figures for Meta and TikTok advertising: spend, ROAS, CPA and CTR. The listing also says it can catch creative fatigue, analyze audiences and placements, and find wasted spend. Two further capabilities round out the analysis side: researching competitor ads and reading lead-form submissions. All of these are capabilities as the Adspirer Social Ads listing describes them.